An architecture studio's agent was asked to produce a materials schedule. It reported success, but the developer is unsure whether it received the floor plans, whether it saved the file, and what it wrote into memory for next time.

The **Resources** tab answers all three questions. It belongs to the Inspector side panel (toggled with `d`) in the Console session viewer for Claude Managed Agents, which Developers and Admins reach through **Managed Agents** > **Sessions**. The tab shows:

- mounted files, where the floor plans should appear;
- repos;
- memory stores, including the memory changes made in this session;
- files in `/mnt/session/outputs`, where she can look for the finished schedule;
- skills under `/workspace/skills`.

If the plans are missing from the mounted files, she has a lead before reading any of the transcript.